`container` and `context_management` are two objects in Anthropic's example response for the beta Claude Messages API. The first has an `id`, an `expires_at` timestamp and a `skills` list. The second has an `applied_edits` list, whose sample entry is of type `clear_tool_uses_20250919` and reports `cleared_input_tokens` and `cleared_tool_uses`.

```json
"container": {
  "id": "container_011CpZohnwH4vuy7gazohgSP",
  "expires_at": "2019-12-27T18:11:19.117Z",
  "skills": [{"skill_id": "pdf", "type": "anthropic", "version": "latest"}]
},
"context_management": {
  "applied_edits": [
    {"cleared_input_tokens": 0, "cleared_tool_uses": 0, "type": "clear_tool_uses_20250919"}
  ]
}
```